**A code comment says "late running result". Isn't that a contradiction?**

*A colleague left this phrase in our agent code for async tools on the Claude Messages API. How can a result be both?*

The two words answer separate questions. First versus late says when a `tool_result` block is sent. The first result sits in the `user` message right after the call, and every later result for that call is a late result. Running versus final says whether the block ends the call. A running result has `status: "running"` and leaves the call open, while any other `tool_result` block is a final result and ends it.

Your colleague means a late result that is also running, which is called a progress update. Async tools work on Claude Opus 4.8 and newer models without a beta header of their own.